# Conversation at a whiteboard: saving money on a Claude Fable 5.2 research agent

Two engineers discuss a Claude API agent that uses prompt caching and runs with thinking enabled on Claude Fable 5.2.

**Ines:** The summarizing steps are simple. I want to send those turns to an older model.

**Tomas:** That loses the cache. Caches belong to a single model, and a model switch has no cache-preserving form. The tools, system and messages caches are all rebuilt.

**Ines:** At least the history would carry over.

**Tomas:** The thinking blocks wouldn't. No model released before Fable 5.2 can read its thinking blocks, and the same holds for Claude Mythos 5.2. When a block is replayed to a model that can't read it, the API drops it on that request.

**Ines:** What does a drop cost, taken alone?

**Tomas:** The messages cache changes from the position of that block onward, while the tools and system caches are untouched. A history-editing check that ends in `drop_block` has the same effect, and nothing avoids it. Blocks that the receiving model can read, returned unchanged, keep the cache intact.

**Ines:** Then I stay on Fable 5.2 and turn thinking off for easy turns.

**Tomas:** Switching thinking on or off between requests invalidates the messages cache on every model. Changing the top-level `output_config.effort` behaves the same way as changing the thinking parameters.

**Ines:** Our config writes the default effort out explicitly. Is that a problem?

**Tomas:** No. Stating the model's default effort is equivalent to omitting it, so pinning it is free as far as caching goes.

**Ines:** What about the summaries?

**Tomas:** Keep the main loop on Fable 5.2 and spawn a subagent for the cheaper sub-tasks.